**`not_evaluated` vs `not_applicable` in Compliance API Security posture results: same thing?**

They share the `rating` `descriptive`, but the causes differ. `not_applicable` says that the control does not apply to the organization. `not_evaluated` says that a setting could not be read, either the control's own setting or another one that decides whether the control applies. The first is an answer, and the second means that the result is unknown for that request.

A third status, `descriptive`, has the same rating and belongs to information-only controls, which are reported rather than rated. An attestation on an information-only control is never shown, whatever its value, so `attestation` stays `null`. The Security posture page labels all three statuses Descriptive.